**Q: We run Claude Managed Agents self-hosted. I assume Workload Authorization Grant is only for hosted deployments and we'll have to wait?**

Self-hosting doesn't rule you out. As of December 8, 2026, Workload Authorization Grant (WAG), the OAuth-based open standard for giving agents a traceable identity and scoped access, was available in Claude Managed Agents for both hosted and self-hosted deployments. The catch is the stage of release: in Claude Managed Agents it was a private beta, so you needed to request access. Claude Tag was further along on that date, offering WAG as a public beta, with documentation as the place to start.